**Rows 12, 13, and 14 of the Security posture decision table**

These rows of the Compliance API's daily check cover a present attestation that differs from the newest stored activity.

- Row 12 (Expected): an `attested`, `changed`, `renewed`, or `cleared` activity is newer than `attested_at`, and another activity comes from almost the same time. Such changes can be stored in either order.
- Row 13 (Look into): the same, with no second activity. Contact Anthropic support once.
- Row 14 (Look into): an `attested`, `changed`, or `renewed` activity's `created_at` equals `attested_at` and `state` is `in_force`, but `status` does not pair. Contact Anthropic support once.